After limiting a wiki credential to one host and a few API paths, a platform engineer named Dana assumed Claude would see only her team's pages. Then Claude answered a Slack question with content from another department's space, and she suspected the limits had failed.

They worked as designed. In Claude Tag, where a connector gives Claude its own credential for a tool, the host, path, and method restrictions on a credential control which API endpoints Claude can call. They don't control which records those endpoints return. An allowed endpoint can still hand back anything the connected account is able to read.

Dana should keep her endpoint restrictions and also narrow the account in the wiki, giving the service account read access to only the spaces or pages Claude should see. The restrictions are meant to be used alongside account-level scoping and never as its replacement.